`defer_loading` is a per-member setting in the `configs` object of the Claude Messages API browser toolset (`browser_toolset_20260801`). It is optional, takes a boolean or null, and defers loading for the member under whose key it appears. Although it is written per member, it comes with a toolset-wide constraint: every enabled member of the toolset has to resolve to the same `defer_loading` value. Here it is shown on the `type` member:

```json
{"type": "browser_toolset_20260801", "configs": {"type": {"defer_loading": null}}}
```